Why would sending more events fail to restart a Claude Managed Agents session that has not ended? If the session paused at its spend cap, events cannot resume it, whatever their type. Work continues only after the session's `budget` is changed, typically to a higher amount, or removed. An application that prefers not to touch the budget simply regards the session as finished. This state is identified by `stop_reason.type` being `budget_reached` on the `session.status_idle` event.